`multiagent_20261001` is the Claude Managed Agents multiagent orchestration type on which Anthropic ran its subagent measurement, October 21 to 23, 2026. The setup had one predefined agent as the subagent, with inline agents and dynamic workflows turned off. The workload was 134 repository coding tasks, each graded pass or fail by tests that the agent cannot see, with five attempts per task in each of three runs. Reported costs are token costs at list prices with 5-minute prompt caching, each request priced on its own prompt length, and they exclude session runtime.